**The emergency exception for government requests to Anthropic**

The emergency exception in Anthropic's government request policy allows disclosure of customer or end-user information without the valid legal process, such as a subpoena or warrant, that is otherwise required. It has two conditions, and both must hold. Anthropic must believe that there is an emergency that may result in imminent physical harm or death, and it must also believe that providing the information without delay may avert that emergency.